After reading his briefing for the coming week, Dele, an agency account director, ends up with a scatter of follow-ups: someone must pull the campaign numbers before Tuesday, someone else has to update the pitch deck by Thursday. He has been scribbling these on sticky notes and losing track of who took which.

The Productivity plugin for Claude Cowork includes a skill for this step, /task-management. It tracks the prep tasks and owners that fall out of the week-ahead briefing. The plugin's /start skill does the earlier job, walking next week's calendar and writing a context-and-agenda brief per meeting. Dele runs /start first to get the briefs, then runs /task-management so the prep work those briefs surface is recorded along with the person responsible for each item.